`claude-sonnet-5-6` and `claude-sonnet-5-5` share a beta with eight other models. Those are `claude-opus-5-6`, `claude-opus-5-5`, `claude-opus-5`, `claude-mythos-5-2`, `claude-mythos-5-1`, `claude-fable-5-2`, `claude-fable-5-1` and `claude-fable-5`. All ten are listed as supported for the Claude Platform feature that bills previously cached tokens as cache reads when a refused request is retried on a different model. That feature is fallback credit.